**Locating and labeling image regions with Claude, with JSON output**

Locating and labeling regions is a Claude vision capability that returns bounding boxes, points and UI element positions for tables, form fields, chart elements and UI components. OCR pipelines, form extraction, chart parsing and UI element location all build on it. The answer can come as machine-readable JSON instead of prose when the request defines a schema with structured outputs. One suitable shape holds an `[x1, y1, x2, y2]` array for each detected element, as in this result, whose field name the developer chose:

```json
{"boxes": [[40, 120, 880, 460], [40, 520, 880, 910]]}
```